A freelance developer named Tomás can't get `claude remote-control` to run in a client's repository. His own `.claude/settings.local.json` says `"disableRemoteControl": false`, so he assumes the block must be a bug.

It is the intended behavior. The Claude Code setting `disableRemoteControl` turns off Remote Control, and on Claude Code v2.1.339 or later a `true` from any settings scope applies even when a higher scope sets `false`. The client's checked-in `.claude/settings.json` contains this:

```json
{
  "disableRemoteControl": true
}
```

That single `true` is enough to make Claude Code refuse the command. A `false` has weaker force: it leaves Remote Control available only as long as no other settings source turns it off. For Tomás to use the feature in this repository, the `true` has to come out of the project file.